Hannah writes specifications in Notion and implements them with Claude Code. She wants Claude to reach the workspace itself, but she has seen several connection types mentioned and is unsure which suits a service that lives in the cloud.

For remote MCP servers, which give Claude Code access to hosted tools through the Model Context Protocol, HTTP is the recommended option. It is the most widely supported transport for cloud-based services. The command takes a name for the server and its URL:

```bash
# Basic syntax
claude mcp add --transport http <name> <url>

# Connect to Notion
claude mcp add --transport http notion https://mcp.notion.com/mcp
```

Hannah runs the second command, and Claude Code then has a server named `notion` pointing at `https://mcp.notion.com/mcp`. The SSE (Server-Sent Events) transport is deprecated, so HTTP servers should be used where available. As with any server, she should verify that she trusts it before connecting.